Requests for new AI software keep piling up on a purchasing manager's desk, and by the time one clears review, staff are already asking for something newer. DoorDash faced the question of speed when it introduced Claude Code in 2025. Co-founder and CTO Andy Fang told Boris Cherny, creator of Claude Code at Anthropic, in an Office Hours interview that DoorDash worked "pretty closely" with its IT security teams to set up a special procurement and review process for AI tools. His reason was pace: the industry and the landscape were moving so fast that DoorDash wanted people to get access "pretty much right away." The tools still went through a review, but through a process made specifically for this category and arranged together with the IT security teams.